The Spark plugin, which connects Claude to a user's email inbox, finds its tools at run time. According to its Claude marketplace listing, the tools are discovered dynamically when Spark Desktop is running. The listing gives the result in these words: "Claude always sees what's actually available." The stated condition for this discovery is that the Spark Desktop application is running.